Zendesk's custom agents, which run on Claude, target the work that happens between a customer's first message and the final outcome. Anthropic's Zendesk case study gives exceptions to a return policy, complicated warranty claims and detailed billing questions as examples. Smaller companies had handled this work with people, one request at a time. Larger companies with AI teams had built one-off automations, which took a lot of engineering time and covered only the easiest cases.